A token endpoint handler for Claude Managed Agents should expect an `application/x-www-form-urlencoded` POST from Anthropic that has neither a client ID nor a secret. Its `grant_type` decodes to `urn:ietf:params:oauth:grant-type:jwt-bearer`, and its `resource` is the value from your protected resource metadata. A `scope` such as `tickets:read` may or may not be present, so the handler can't depend on it. The JWT to verify, called a workload authorization grant (beta, available by request), arrives in the `assertion` parameter.